**A separate account as the foundation of srt's Windows sandbox**

Anthropic Sandbox Runtime (srt) restricts the filesystem and network access of arbitrary processes. Its Windows support is alpha, and it rests on one decision: the sandboxed command runs as a dedicated local account, `srt-sandbox`, and not as the user who called it.

Starting the command takes two hops, performed by the bundled `srt-win.exe` helper. The broker calls `CreateProcessWithLogonW` to start a runner as `srt-sandbox`. The runner then spawns the target under a restricted token inside a job object. The child inherits the sandbox account's isolated profile, so `%USERPROFILE%`, `%TEMP%` and `HKCU` belong to `srt-sandbox`. Its environment is fresh, overlaid with only the broker's `PATH` and the generated proxy variables.

According to the srt README, a distinct user SID (security identifier) structurally closes the surrogate-spawn class of escape, in which a child gets a process started out-of-band. The routes it names are Task Scheduler, `PROC_THREAD_ATTRIBUTE_PARENT_PROCESS` onto a broker-owned process, BITS, and out-of-process COM with `RunAs="Interactive User"`. Any process spawned this way still carries the `srt-sandbox` SID. The connections it makes itself remain subject to the Windows Filtering Platform (WFP) egress fence, and it has no rights on the calling user's files. Traffic that a system service carries for such a process is a separate matter and is listed as a known limitation.

File access follows from the same identity. The account has no inherent rights on the caller's files, so isolation is enforced through NTFS discretionary access control lists. At `initialize()`, srt writes additive, inheriting explicit ACEs (access control entries) for the sandbox account and, on `allowWrite` roots, for the sandbox group and an identifier of the root's own. It never rewrites or replaces a path's existing security descriptor.